**Store test commands and results**

The store test checks the file store of the Files API (preview) whenever a self-hosted Claude Managed Agents server starts. Print its result with the command for your platform:

```bash
# Kubernetes
kubectl -n cma-server logs -l anthropic.com/role=server --tail=-1 | grep 'file store'

# Docker Compose
docker compose logs cma-server | grep 'file store'
```

A ready store logs `the file store works: the server wrote, read and deleted an object`. A failure logs `the file store failed its check`, and the `error` field of that line explains why. With no such line at all, read the logs to confirm the server started.